An ID of the form `enac_...` in a Claude API webhook payload (webhooks are in beta) identifies an enforcement action on a user profile. It is the value of `enforcement_action_id`, and it comes with `user_profile_id` for the profile that the action is on, `organization_id`, and a deprecated `id` field. Two events use this set of fields. The opening of an action is reported as `user_profile.enforcement_action_opened`, and its resolution is reported as `user_profile.enforcement_action_resolved`.